**Manual MCP servers and custom connectors in Claude Desktop**

Manually added MCP servers and custom connectors are the two ways to use an integration that the Claude Desktop connector directory doesn't list. The directory holds connectors, which are MCP servers with a graphical setup flow, for the Code tab. Creating a custom connector is covered in the help article at https://support.claude.com/en/articles/11175166-getting-started-with-custom-connectors-using-remote-mcp.